Turning a model's name into its Claude API ID follows a visible pattern for six of seven models: lowercase words, with hyphens in place of spaces and the version's dot. Claude Opus 5.6 becomes `claude-opus-5-6`, Claude Fable 5.2 `claude-fable-5-2`, Claude Sonnet 5.6 `claude-sonnet-5-6` and Claude Haiku 5.5 `claude-haiku-5-5`. The previous Opus and Sonnet models, Claude Opus 5.5 and Claude Sonnet 5.5, are `claude-opus-5-5` and `claude-sonnet-5-5`. The previous Haiku model adds a date suffix, so Claude Haiku 4.5 is `claude-haiku-4-5-20251001`.